**Q: I was about to hand-write Kubernetes manifests for the MCP tunnel stack. Is that necessary, and can anyone on Claude Platform use this today?**

Anthropic offers a Helm chart that installs the tunnel stack on a Kubernetes cluster, so start there. The tunnel stack is what runs inside your network and dials in with the tunnel token; until it is running, no traffic reaches your private MCP servers. The Helm deployment guide covers both the programmatic-access flow and the manual flow: https://platform.claude.com/docs/en/agents-and-tools/mcp-tunnels/deploy-helm

As for availability, MCP tunnels on Claude Platform are in research preview and you have to request access before trying them. The form is at https://claude.com/form/mcp-tunnels. For a single host instead of a cluster, there is a Docker Compose deployment.